Allow and block entries, the two kinds of domain entry (host rule) in a Claude Tag Bundle, have opposite defaults. An allow entry is narrow, covering `GET`, `HEAD`, and `OPTIONS` on port 443 and nothing else. A block entry is broad, matching every port, method, and path. Even so, blocking doesn't close every route to the host: opening a page with Claude's fetch tool is one that remains. The Claude Tag API for creating entries is a beta limited to Claude Enterprise organizations.